**Send request** is the final click when asking for higher rate limits on Claude Models on Google Cloud (Anthropic managed). Before it, open the Claude Console's Rate limits page, click **Request higher limits**, and complete every field; rough estimates are acceptable for the numbers. Anthropic Support reviews the submission and answers at the contact email. Each organization gets one request every 24 hours. The form can't be used by organizations with HIPAA readiness enabled, a zero data retention (ZDR) arrangement, or customer-managed encryption keys (CMEK) turned on.